Sign-in worked perfectly on Viktor's laptop. Then he moved the deployment behind an ALB, the load balancer his platform team uses, and login started failing.

On a Claude apps gateway, this pattern points to `public_url`. When that setting still names the local address or the inner `http://` origin, the identity provider (IdP) receives the wrong `redirect_uri`, the address to which it sends users after they authenticate.

Viktor has two things to change. First, in `gateway.yaml`, he sets `listen.public_url` to the external `https://` origin that developers reach. Second, he registers `<public_url>/oauth/callback` with the IdP. If his external origin were `https://gateway.example.com`, the redirect URI to register would be:

```
https://gateway.example.com/oauth/callback
```